For a launch review, the tech lead of a boat-rental app has to list every dependency of the new booking agent with its release stage and any special request settings. The entry for Claude Managed Agents has two parts.

First, the stage: Claude Managed Agents is in beta on the Claude API, and it is likewise in beta on Claude Platform on AWS. Choosing one of those platforms over the other does not change that status.

Second, the setting: the feature's beta header is

```
managed-agents-2026-04-01
```

The value should be copied exactly, including the date. Session inspection and usage tracking, such as reading a session's `usage` totals, belong to Managed Agents and carry the same beta status and header, so the review can cover them in the same entry.